**Briefing: when an action deserves its own tool**

**Document.** "Agent Harness Design: 3 Patterns for Harnessing Claude's Intelligence" was published on April 2, 2026. Its author is Lance Martin, a member of technical staff on the Claude Platform team. An agent harness, in its definition, is the software scaffolding that turns a model into a working agent.

**Issue.** An application's security boundary and UX surface are not necessarily known to Claude, the article says. With a bash tool, Claude has broad programmatic leverage, while the harness sees only a command string that has the same shape whatever the action. Promoting an action to a dedicated (declarative) tool gives the harness a hook for that action, with typed arguments to intercept, gate, render or audit.

**Three grounds for promotion.**

- *Security.* Actions that need a security boundary are natural candidates. Reversibility is often a good test: user confirmation can gate hard-to-reverse actions such as external API calls.
- *UX.* When an action has to be presented to a user, a tool can appear as a modal that displays a question clearly, give multiple options, or block the agent loop until feedback arrives.
- *Observability.* A typed tool yields structured arguments that the harness can log, trace and replay.

**Ongoing review.** The article holds that each step change in Claude's capability calls for re-testing assumptions about what it can't do. Structure and boundaries should be pruned over time with the question "what can I stop doing?", because dead weight in a harness can bottleneck Claude's performance.

**Resource.** For using all the tools and patterns that it discusses, the article directs readers to Anthropic's claude-api skill.